**I'm pretty new to this. My app downloads a lot through Claude's Files API. Could that slow down my uploads, or my Messages API calls?**

It could affect uploads, but not your Messages API rate limits. The Files API has one rate limit per organization, and five operations share it: upload, list, retrieve, download, and delete. Heavy downloading therefore uses the same allowance that your uploads need, along with any listing, retrieving, or deleting done elsewhere in your organization. The Messages API is limited separately, through requests per minute, input tokens per minute, and output tokens per minute for each model class, and Files API requests don't draw on those limits. Budget all five file operations as one total.